**Which prefix change is expected?**

A request log for a Claude Haiku 5.5 service shows that the earlier messages of a conversation differ between two consecutive calls. With preserved thinking, the Claude API validates thinking blocks against the conversation sent before them, so a reader has to know whether this difference was intended. Exactly one kind of event is a legitimate change to the prefix, and logs should mark it by name as the single sanctioned boundary. That event is compaction.